Priya, a product designer who has never loaded firmware onto anything, wants to know what will happen to her new keyboard gadget before she lets an assistant touch it.

She is using the cwc-makers plugin for Claude Code, which onboards the Code-with-Claude Makers Cardputer kit. Her part starts simply: she plugs the M5Stack Cardputer-Adv in over USB-C and types:

```
/maker-setup
```

Claude then clones the `moremas/build-with-claude` repository from GitHub. Next it detects the connected device and flashes, meaning writes, UIFlow 2.0 firmware onto it. After that it installs an app bundle made of Claude Buddy, Hello and Snake. One step needs her hands, pressing the download-mode button on the back of the device, and Claude walks her through it.